The Claude Cowork Product Guide, published by Anthropic, lists "Draft a board update" and "Help me get ready for tomorrow" as less effective prompts in its illustrative examples for document creation and for calendar and meeting prep. The effective board update prompt uses the template at /Templates/Board Update Q1.docx for structure, the 'Q2 KPIs' sheet for metrics, and the last three weekly updates in /Updates/2026 for tone and recent context, then asks for "One page, no jargon." The effective meeting prompt likewise points to prior meeting notes, feedback items and Slack threads, and requests a one-page brief.